Sofia teaches a web development course. One student, whose port 3000 was busy, saw Claude ask whether the server needed that exact port. Another student in the same spot saw no question, and the server simply started elsewhere.

The difference is the Claude Desktop version. Both students left `autoPort`, the port conflict field in the Code tab's `.claude/launch.json`, unset. Before Claude Desktop v2.37337.0, Claude asked in that case whether the server needed the exact port and saved the answer in `launch.json`.

From v2.37337.0, the server gets the next free port. It stays stopped only if it starts through an `npm`, `yarn`, `pnpm`, or `bun` script, that script hardcodes the preferred port or can't be inspected, and `runtimeArgs` doesn't carry the port.